**Q: What is Runway Creative, exactly? Is it only for video?**

It covers more than video. Runway Creative is an AI platform for generating and editing three kinds of media: video, images and audio. It works from material the user already has, namely their own footage, product shots and brand assets, so a team can bring its existing visuals into the work. As for its reach, Runway's listing on the Claude Marketplace says the platform is used by more than 65 million creators. That figure is the listing's own claim about Runway Creative's user base.